Account health should be tracked regularly rather than checked only when something breaks, and Claude Cowork can write a fresh summary for every account each week. A request for that reads: "/schedule Every Monday at 7am, run /pipeline-review for each account in my book and write the summary to the matching health folder under Accounts. Roll up anything red into one digest at the top." Recurring runs like this are scheduled tasks, created by typing /schedule in the prompt or through Scheduled in the Cowork sidebar.